**Our local MCP server sometimes needs to ask the user something in the middle of a tool call. It also can't have two instances running. Will Claude Desktop cope?**

It handles the questions, but the single-instance limit needs care. Claude Desktop v20.12914.0 (2026-12-31) added forms from local MCP servers listed in `managedMcpServers` for third-party (3P) deployments. If such a server asks a question during a call, the user can answer it, though the first such call can fail.

The catch is that each session that uses the server then runs its own copy. Since yours can run only once at a time, the administrator should block the tools that ask questions in `toolPolicy`.